A developer named Tomás built a connector for Claude that includes an MCP App with embedded websites. He assumed the review badge on a listing was purely cosmetic and had no bearing on what his app could show.

That assumption is wrong. In Claude, a connector's label (Verified, Community or Custom) reflects the level of review Anthropic gave it, and it has two kinds of effect. First, it shapes how the connector is displayed and discovered in the Connectors Directory. Second, it affects some of what the connector can do inside Claude, for example whether an MCP App's embedded websites and entry points are available. Tool access is a separate matter: once connected, a Community connector's tools have the same capabilities and access as any connector the user grants. Tomás should account for the label when planning those app features.